Can an agent in Claude Managed Agents look at a screenshot or a PDF manual stored on its local filesystem? It can, using the same tool that opens ordinary text files. That tool is `read`, one of the eight built-in tools of `agent_toolset_20260401`. Besides text, images and PDFs, it also accepts Jupyter notebooks, so a notebook saved locally is opened the same way.